Out of 80 baseline cases for a Claude-powered ferry-timetable assistant, 9 scored zero. The developer divides total points by 80 and calls that the starting score, without knowing whether those zeros were bad answers or runs that broke.

The `/claude-api hillclimb` workflow, for iterating on a Claude app against a fixed eval, requires triaging every zero-scoring baseline case before round 1, not just a sample. Each one is classified as either a harness error, where the eval machinery failed, or a grader verdict, where the output was judged and earned zero. The evidence is in the per-case error field or the errors sidecar, wherever the runner records failures.

Harness-error cases are excluded from the scored denominator. If 4 of the 9 prove to be harness errors, the baseline is scored over 76 cases, and the 5 grader verdicts stay in.